A public library already runs a server that exposes catalog search and hold requests as tools for AI models. Its one developer, writing a patron assistant in Rust, hoped for a function in the Claude client that would take that server and wire its tools up in a line or two.

The server speaks MCP, the Model Context Protocol, and the Anthropic Rust SDK (the `anthropic` crate, in beta) ships without MCP helpers. Two routes remain on the Claude API.

The first is the MCP connector, which takes the place of the missing helpers. The second is to declare the server's tools as the application's own tools: the Rust code defines catalog search and hold requests in its request and passes Claude's calls on to the server. Since the Rust SDK also lacks a tool runner, that second route means writing the tool loop manually.